The "Finishing work" text is a system prompt addition that tells Claude Fable 5.2 to keep going while requested work remains. One consequence is that the model asks for permission less often. Developers who add the text should therefore keep a confirmation step of their own for risky or irreversible actions. In Anthropic's replays of agentic coding sessions at `medium` effort, a version of the text removed most endings that ask permission or offer to continue.